"What does reused text cost per million tokens?" asks the product manager of a contract-drafting tool that sends the same clause library with each request. The developer is about to answer with one number, then realizes that the tool calls more than one Claude model.

With prompt caching, retrieving stored content is billed as a cache read, also called a hit, and no single price covers every model. The multiplier on the base input price runs from 0.025x to 0.1x.

The lowest multiplier, 0.025x, applies to four models. Claude Fable 5.2 and Claude Mythos 5.2 charge $0.20 per million tokens read, and Claude Fable 5.1 and Claude Mythos 5.1 charge $0.25. The Mythos models are limited to verified organizations. Claude Fable 5, by contrast, uses 0.1x and charges $1, so the developer's answer has to name the exact model version.